**The `enforcement` field**

`enforcement` is a field in the response of the Claude API's beta Get IP Allowlist endpoint, `GET /v1/organizations/ip_allowlist`. It is an object whose `type` takes one of two values: `"enabled"` when the organization's IP allowlist is enforced, and `"disabled"` when it is not. An unenforced list looks like this:

```json
"enforcement": {
  "type": "disabled"
}
```

The field is read-only. To turn enforcement on or off, an administrator uses the organization's settings.